`ant beta:environments create` and `ant beta:agents create` are the two commands that the Eval-Driven Agent Development workshop from Anthropic uses to create its cloud environment and its Claude Managed Agent. Each one reads a YAML definition from standard input:

```bash
ant beta:environments create < resources/workshop-pptx.environment.yaml
ant beta:agents create        < resources/agent.yaml
```

The participant then pastes the returned IDs into `src/create-slides.ts`, filling in `ENVIRONMENT_ID`, `AGENT_ID` and `WORKSPACE_ID`.